At a regional transit authority, the trip planner is written in Java, the rider website in PHP and the fleet dashboard in C#. All three teams want to check which repositories their agent sessions hold, and a snippet pasted from one codebase fails to compile in the next.

Claude Managed Agents (beta, header `managed-agents-2026-04-01`) lists session resources through `GET /v1/sessions/{session_id}/resources`, and each SDK spells the method in its own style:

| SDK language | Method |
| --- | --- |
| Java, Rust | `client.beta().sessions().resources().list()` |
| PHP | `$client->beta->sessions->resources->list()` |
| C#, Go | `client.Beta.Sessions.Resources.List()` |
| Python, TypeScript, Ruby | `client.beta.sessions.resources.list()` |

The trip-planner team chains method calls, the website team uses PHP arrows, and the dashboard team capitalizes each segment. The dashboard code also reads each resource's identifier as `ID`, the C# and Go spelling of `id`.